When no base URL is configured, the Anthropic C# SDK uses `"https://api.anthropic.com"` for Claude API requests. A different address can be supplied through the `ANTHROPIC_BASE_URL` environment variable, which corresponds to the `BaseUrl` property of `AnthropicClient`. The two credential options have no default. An API key placed in `ANTHROPIC_API_KEY` maps to the `ApiKey` property, and a token placed in `ANTHROPIC_AUTH_TOKEN` maps to `AuthToken`.